`registerTool` comes with a set of requirements in Anthropic's mcp-builder Node/TypeScript guide for v1 of the MCP (Model Context Protocol) TypeScript SDK. Every tool should explicitly provide `title`, `description`, `inputSchema` and `annotations`. The `inputSchema` must be a Zod schema object and not a JSON schema, since Zod supplies runtime input validation and type safety. All parameters and return values are to be typed explicitly. An input schema in the guide's quick reference reads:

```typescript
inputSchema: { param: z.string() },
```